`AnthropicBedrockMantleClient` is the Bedrock client class of the Anthropic C# SDK for the Claude API, and its namespace is `Anthropic.Bedrock`. It should not be confused with `AnthropicAwsClient`, which is a different client located in `Anthropic.Aws`. Each of the two is a separate NuGet package, so installing one does not stand in for the other.

```csharp
using Anthropic.Bedrock; // AnthropicBedrockMantleClient
using Anthropic.Aws;     // AnthropicAwsClient
```